**We're pushing several QuickDesign creatives to Meta at once, and each one needs its own copy. How do I avoid giving them all the same caption?**

Put the per-design settings in a JSON file and pass it to the QuickDesign CLI with `--designs-json`:

```bash
quickdesign meta publish … --designs-json ./ads.json
```

The file holds a JSON array with an object for each design:

```
[{"design_id":1234,"caption":"…","headline":"…","cta_type":"SHOP_NOW","target_url":"…"}, …]
```

Each object has five fields. `design_id` identifies the design, `caption` and `headline` carry its text, `cta_type` sets the call to action (`SHOP_NOW` in this example), and `target_url` gives the link. This is how `quickdesign meta publish` handles per-design customization such as a different caption on each ad.